**Developer tier of the ClickHouse Best Practices plugin**

ClickHouse Best Practices, a plugin in Claude's marketplace that offers rules for ClickHouse schema design, query optimization and data ingestion, carries the developer tier Verified. The marketplace explains the label in one line: "Verified plugins come from developers whose identity Anthropic has verified." The tier, as defined there, is a statement about the identity of the plugin's developer and about Anthropic having checked it.